New Look is the redesigned chat panel and sessions list in the Claude Code extension for VS Code. It is on by default under a specific condition: the user first installed version 2.1.339 or later of the extension, and did so in desktop VS Code. Anthropic's changelog stated this default on December 7, 2026.